# Decision guide: how many images belong in one Claude request?

Four separate limits decide how large a group of images can be. Work through them in order.

**Which count ceiling applies?** On the Claude API, a model with a 200k-token context window takes up to 100 images per request, and any other model takes up to 600. On claude.ai, each message holds 20.

**Is each image acceptable alone?** No image may exceed 8000x8000 px. The size cap per image is 10 MB on the Claude API and on Claude Models on Google Cloud (Google managed), and 5 MB on Amazon Bedrock, all measured base64-encoded. For claude.ai the cap is 10 MB.

**Will the API request exceed 20 images?** If so, a stricter dimension limit applies to all images in it. An image beyond that limit triggers an `invalid_request_error` that refers to "many-image requests" and reports the current pixel limit. Choose one of two approaches that are safe on every platform:

- Send 20 or fewer image and document blocks when the images must stay large.
- Resize so that neither side is over 3,000 px when a bigger group must travel together.

**Does the whole payload fit?** The first-party Claude API caps a request at 128 MB, and other platforms set their own caps. That ceiling can arrive well before image number 600. For a large group, upload through the Files API, which stores a file and returns a `file_id`, then reference each image by that ID so the request body stays small. Amazon Bedrock and Claude Models on Google Cloud (Google managed) accept only base64 sources, so this route is unavailable there.

File references do not guarantee the full count. Many large images can still make a request fail short of 600, so lower their dimensions or file sizes before the upload.